**Is the claude-for-financial-advisors code of conduct based on the Contributor Covenant? Which version?**

It is, and the version is 2.1. The CODE_OF_CONDUCT.md file in Anthropic's GitHub repository anthropics/claude-for-financial-advisors, which holds the Claude for Financial Advisors plugin for Claude Cowork, ends with an attribution line: "This Code of Conduct is adapted from the Contributor Covenant, version 2.1." The word used is "adapted," so the file is described as an adaptation of that document. Before the attribution, it sets out the project's commitment, expected behavior, unacceptable behavior, scope, reporting and enforcement.